**I expected `terraform apply` to kick off a Managed Agents session once my agent and environment were created. What block am I missing?**

None, because sessions aren't resources in the Anthropic Terraform provider (`anthropics/anthropic`). You start a session outside Terraform, using values that your configuration exposes as outputs.

Output the agent's `id` and the `environment_id`, which every session needs. If the session should name them, also output the agent's `version`, the `vault_ids`, and any memory stores to mount as `resources`. Then pass those values to the SDK's method for creating a session. For sessions that should start on a schedule, use a scheduled deployment instead.